Anthropic emails a Claude Enterprise member by default when their spend limit increase request is approved. An organization whose own system notifies the member can turn that email off with `suppress_notification=True`. In Python, the flag goes to the Spend Limits API's beta method `increase_requests.approve`, with the request ID and the new `amount` (`"75000"` is $750.00 in USD):

```python
client = anthropic.Anthropic()

approved = client.beta.organization.spend_limits.increase_requests.approve(
    "slir_01AbCdEfGhIjKlMnOpQrSt",
    amount="75000",
    suppress_notification=True,
)
```

The call works for Claude Enterprise organizations only, with an Enterprise Admin API key scoped for `write:spend_limits`.